# How to keep Claude Code worktrees small in a large monorepo

Claude Code creates git worktrees, which are extra working directories of one repository, for the `--worktree` flag, the `EnterWorktree` tool, isolated subagents, and background sessions. Left unconfigured, each one checks out the whole tree and has no symlinked directories. These steps change that through the `worktree` object in `settings.json`.

**1. List the directories you need.** `worktree.sparsePaths` takes an array of directory paths relative to the repository root. Claude Code uses git sparse-checkout to write those directories, plus the root-level files, to disk. In a large monorepo this is faster than a full checkout.

**2. Put `.claude` in that list.** Including it gives each worktree the repository's `.claude/settings.json` and `.claude/rules/`.

```json
{
  "worktree": {
    "sparsePaths": [".claude", "packages/my-app", "shared/utils"]
  }
}
```

**3. Expect a change in the git config.** For as long as a sparse worktree exists, git enables `extensions.worktreeConfig` in the repository's shared `.git/config`.

**4. Link large directories instead of duplicating them.** `worktree.symlinkDirectories` is also an array of paths relative to the repository root. Claude Code symlinks each listed directory from the main repository into the worktree, so no second copy takes up disk space.

```json
{
  "worktree": {
    "symlinkDirectories": ["node_modules", ".cache"]
  }
}
```

**5. Handle gitignored files separately.** Copying a file such as `.env` into new worktrees is not done with a setting. Add a `.worktreeinclude` file to the project root for that purpose.